A nursing student has a semester's worth of lecture slides, scanned PDFs and typed notes, and wants them turned into something she can practice with instead of rereading. Kuliko AI is a partner plugin in the Claude marketplace, listed under the tagline "Your Learning Companion", that addresses this. It connects a user's Kuliko study library to Claude. According to Kuliko's listing, the connection transforms notes, PDFs, slides and documents into four kinds of study material: flashcards, quizzes, summaries and mind maps. The material is generated from the learner's own notes. To begin, she opens the Kuliko AI page in the Claude marketplace and selects "Add to Claude", which opens in a new tab.